The fto-triage skill, part of the ip-legal plugin in Anthropic's claude-for-legal repository, runs an intake covering five things: the product or process, technical detail, jurisdictions, known patents and timing. A preliminary patent search follows if a connector is available, either Solve Intelligence Patents or another patent-research MCP (Model Context Protocol) connector. Without one, the skill has Claude state that in the output and continue with the patents the user has supplied.